A backend developer at a publishing house is building an internal admin screen in Go. One view shows all the spending caps configured for the organization, and clicking a row opens a detail view for that single cap.

Two beta methods in the Anthropic Go SDK cover these views. The table comes from `client.Beta.Organization.SpendLimits.List`, which sends GET /v1/organizations/spend_limits and returns a `*pagination.PageCursor[anthropic.BetaSpendLimit]`. The detail view comes from `client.Beta.Organization.SpendLimits.Get`, which needs only the spend limit's ID as a string, sends GET /v1/organizations/spend_limits/{spend_limit_id}, and returns one `*anthropic.BetaSpendLimit`.

```go
// client: the SDK client; ctx: a context.Context
// params: anthropic.BetaOrganizationSpendLimitListParams
page, err := client.Beta.Organization.SpendLimits.List(ctx, params)

// spendLimitID: string
limit, err := client.Beta.Organization.SpendLimits.Get(ctx, spendLimitID)
```

`List` takes a params struct, while `Get` takes none. Each also returns an `error`.